**Q: I'm writing a handler for Claude Platform organization webhooks. Which events should open and close an alert about our encryption key?**

Use the pair of event types added on November 16, 2026, for customer-managed encryption keys:

- `external_key.failed` is sent when your key management service keeps refusing the key. Open the alert on this event.
- `external_key.recovered` is sent when the key works again. Close the alert on this event.

The failure event describes repeated refusal by your key management service, so that service is the first place to investigate. Organization webhooks were in beta when these two event types were added.